**From a slash command to messages in the conversation**

A user opens a menu or types a slash command in a host application, chooses an entry, supplies values for its arguments, and sees messages added to the conversation. Behind that entry, a Model Context Protocol (MCP) server has supplied a message template with parameters, and the user's values fill it in. MCP calls this kind of template a prompt, as explained in `resources-and-prompts.md`, a reference file of the `build-mcp-server` skill in the `mcp-server-dev` plugin.